**Notion rich-text objects**

A rich-text object is the unit of most text in Notion: block content, page and database titles and `rich_text` properties are arrays of them. Each has a `type`, a payload with the same name, optional `annotations`, `plain_text` and `href`. The notion-api skill in anthropics/claude-tag-plugins lists three types: `text`, `mention` (user, page, database, date or link-preview) and `equation`. The `color` values are `default`, `gray`, `brown`, `orange`, `yellow`, `green`, `blue`, `purple`, `pink` and `red`, each also with a `_background` suffix.

```json
{
  "type": "text",
  "text": {"content": "Bold link", "link": {"url": "https://example.com"}},
  "annotations": {"bold": true, "italic": false, "strikethrough": false, "underline": false, "code": false, "color": "default"},
  "plain_text": "Bold link",
  "href": "https://example.com"
}
```